A platform engineer put her company's MCP (Model Context Protocol) server behind a gateway that routes traffic by its own header. Employees also log in with individual accounts, and she assumes she must give up one or the other when connecting Claude.

A Claude custom connector can use request headers together with OAuth, including OAuth with her own pre-registered client credentials. Claude sends the headers on every request alongside the OAuth bearer token. This serves to verify where a request came from, to pass additional client metadata, or to work with tunnels and gateways that need their own routing header.

One name is off limits: on an OAuth connection she can't configure `Authorization` as a request header, because OAuth uses it. A custom header name also needs Anthropic's approval, or Claude rejects the save with an error.